`run_agent`, the Python coroutine that runs any lead or helper in the Claude Cookbook multi-agent latency notebook, handles failures by role. An exception marks the agent "crashed". For a helper, the crash message becomes its final report, so the team keeps going; for the lead, which has no `report_to`, the exception is re-raised. The default is `max_turns=40`, and hitting it returns `[name stopped after max_turns=40]` with the agent's name.

```python
except Exception as e:
    hub.status[name] = "crashed"
    final = f"[{name} crashed: {e!r}]"
    log(hub, clock, name, final)
    if report_to is None:
        raise
```